**Reading a Test Fixture: INC-2038 in Anthropic's On-Call Kit**

Anthropic's GitHub repository `anthropics/oncall-kit` contains a file at `test-fixtures/corpus/threads/INC-2038.md`. It looks like a conversation copied from a team's incident channel, but it describes no real outage. Its heading carries the label "FICTIONAL — test fixture", and it is dated 2026-06-08. The thread reads:

```markdown
# INC-2038 — 2026-06-08 (FICTIONAL — test fixture)

**alerts-bot** [2026-06-08 08:31] 🔔 `deploy-lag` firing — see #ci-alerts.
**Priya Shah** [2026-06-08]: on it. 👀
**Priya Shah**: error rate by release tag; diffed the release against previous; checked canary results in the pipeline.
**Priya Shah**: root cause: deploy lag on staging branch overnight.
**Priya Shah**: fix: auto-recovered; noted.
**Priya Shah** [+11m]: metrics back to baseline. resolving. ✅
```

Each of the six messages plays one part in the life of an incident:

1. **Alert.** A bot named `alerts-bot` announces that `deploy-lag` is firing and points readers to #ci-alerts.
2. **Acknowledgement.** The engineer in the thread, Priya Shah, takes the incident with "on it."
3. **Investigation.** Three steps are recorded: looking at error rate by release tag, diffing the release against the previous one, and checking canary results in the pipeline.
4. **Root cause.** The invented cause is deploy lag on the staging branch overnight.
5. **Fix.** The problem is recorded as "auto-recovered; noted."
6. **Resolution.** A message stamped `+11m` reports metrics back at baseline and closes the thread.

The format matches a kind of input that the On-Call Kit is built to read. According to the repository's README, the kit's guided setup drafts playbooks from a team's own incident history, which includes alert threads.